**My plan is to inspect my Claude API agent's bash commands and pause the dangerous ones for confirmation. Good enough?**

It's the harder route. Bash hands your harness, the code that handles Claude's tool calls, an opaque string. A `send_email` tool is easy to gate, while `bash -c "curl -X POST ..."` is not.

Actions that need gating at a security boundary are natural candidates for dedicated tools, which have typed arguments the harness can intercept. To choose them, ask how reversible each action is. Hard-to-reverse actions, such as external API calls, sending messages, and deleting data, can be gated behind user confirmation. So promote those to their own tools and put the confirmation step there instead of parsing shell commands.